Setup passed on the first try for a veterinary clinic group that links its appointment server to claude.ai. The engineer now plans to save the secret pasted at the setup prompt in a shared vault, assuming that certificate renewals will ask for it again.

That secret is the setup token of an MCP tunnel in Claude Enterprise. With the **Setup token** certificate option on Docker Compose, the stack's setup component uses it to add its certificate authority (CA) to the tunnel through the tunnel certificate API, which is in beta. A running install and its renewals don't need the token, so revoke it as soon as the setup log ends with `init completed successfully`.

Keeping the token has a cost: until it is revoked or expires, whoever holds it can add or revoke a CA on the tunnel. Ask an Owner to revoke it under **Setup tokens** on the tunnel's page.